Fragments such as ` Francisc` and `o,` are not valid JSON, yet they are how a Claude Messages API stream can deliver a tool call's arguments. In an example `get_weather` call, an empty string comes first, followed by `{"location":`, ` "San`, ` Francisc`, `o,` and ` CA"}`. Joined in order, they read `{"location": "San Francisco, CA"}`. One approach is to accumulate the strings and parse them when `content_block_stop` arrives. Each piece travels in the `partial_json` field of a `content_block_delta` event whose delta type is `input_json_delta`.